Lever fit is the question of whether a proposed latency change reaches the place where a Claude API task actually spends its time. A task's wait is roughly calls × time to first token, plus output tokens ÷ output speed, plus everything outside the model. A change helps only when it moves a term that matters for the workload. If a user names an idea and the time lies somewhere it can't reach, `/claude-api latency-optimize` mentions another lever once, after addressing the user's own.